Eight skills handle the marketing work in one plugin from the Claude plugin marketplace. Writing is covered by content-creation, draft-content and email-sequence, while campaign briefs come from campaign-plan. For checking and analysis there are brand-review, competitive-brief, performance-report and seo-audit. The plugin that includes all eight of these skills is named Marketing.